**When I refresh a Zoom token, `expires_in` comes back in seconds, so I have to convert it before comparing with `Date.now()`. Correct?**

Correct. In the Zoom plugin's token-lifecycle guide (anthropics/knowledge-work-plugins), the refresh response holds three values: a new `access_token`, a new `refresh_token`, and `expires_in` with the value 3600, which is 1 hour counted in seconds. The guide's middleware example takes `now` from `Date.now()` and multiplies `expires_in` by 1000, so the stored expiry is a millisecond timestamp. It saves that expiry together with both new tokens:

```javascript
const { access_token: new_access_token, refresh_token: new_refresh_token, expires_in } = response.data;

await updateUserTokens(userId, {
  access_token: new_access_token,
  refresh_token: new_refresh_token,
  token_expiry: now + (expires_in * 1000)
});
```